The cold-start-interview skill in the corporate-legal plugin (Anthropic's claude-for-legal repository) gives a reason for being modular: "Corporate counsel roles vary more than almost any other in-house function." It offers two contrasting examples. A solo general counsel (GC) at a 50-person startup runs M&A, manages the cap table and acts as secretary to the board. A corporate counsel at a Fortune 500 company might own only §16 filings and the disclosure committee process.